The contact-center/web skill of the partner-built Zoom plugin, in Anthropic's knowledge-work-plugins repository, sets an order for troubleshooting Zoom Contact Center web integrations. One of its four hard guardrails reads: "Validate CSP and allow-list settings before debugging logic." CSP stands for Content Security Policy. Under this rule, checking those two groups of settings comes first and examining the integration's logic comes second.